Reading a transcript in CAIS, a junior advisor sees that the assistant closed its answer by offering to run another search, and that nobody took up the offer. He asks whether Claude missed something.

Leaving it unanswered is what Anthropic's Claude for Financial Advisors plugin instructs. Its file `providers/cais/ask-caisey.md` says that a question CAISey, CAIS's assistant, ends an answer with, offering more detail or another search, is not answered. A read, meaning a lookup through the `ask_caisey` tool about a client's alternative investments or a fund, replies to only one question from CAISey: the one where it lists matching households and asks which is meant. If the answer left needed fields unstated, Claude obtains them through the read's own single follow-up, which asks for those fields in plain words, and not by accepting CAISey's offer.